A background job that checks on a Claude Managed Agents (beta) session every so often has no need to hold a stream open. It can request the session's events by polling, one page at a time, through `GET /v1/sessions/{session_id}/events`. That paginated operation is ListEvents. A client that would rather receive events over a stream uses server-sent events (SSE) instead: it adds `/stream` to the path and calls `GET /v1/sessions/{session_id}/events/stream`, the operation named StreamEvents. Both are read operations on the same session, and both use `GET`.